A lung biologist's lab already has a trained model of an annotated cell atlas. Every few months a collaborator sends new single-cell samples, and she does not want to rebuild the model from the beginning each time.

The label transfer guide in the scvi-tools skill covers this case. The skill is part of the bio-research plugin in Anthropic's knowledge-work-plugins GitHub repository. The guide lists three workflow options for reference mapping, which means predicting cell types in unannotated query data with a model trained on annotated reference data. The first option trains a new scANVI model on the reference, and the second loads a pre-trained model. The third, scArches, is meant for incremental updates. It extends an existing scANVI reference model with the query data and preserves the reference, so no retraining from scratch is needed. She loads her saved model and maps each new batch of cells onto it.